**What did Anthropic add to Claude Managed Agents when it announced scheduling and vault features, and are they generally available?**

Anthropic announced two Claude Managed Agents features together, and both launched in public beta on the Claude Platform rather than as generally available features. The first, scheduled deployments, runs an agent on a schedule so that routine work gets done automatically. The second, environment variables in vaults, lets agents securely access command-line (CLI) tools and other authenticated services, using credentials that the vault stores. The two can be combined: Browserbase, for example, authenticated its browse CLI through vaults to build a catalog of browser skills, and it uses a scheduled deployment to validate that catalog periodically.